**Audit note: reconciling our on-demand compaction inventory by arithmetic**

*Purpose.* Our platform spreadsheet records which Claude models support on-demand compaction, a Messages API beta in which a request with the `compaction` parameter returns a signed summary in place of a reply. This note gives the sums that the Google Cloud and Microsoft Foundry columns must satisfy.

*Check 1: the long column totals 17.* For both Google Cloud offerings (Anthropic managed and Google managed) and Microsoft Foundry (hosted on Anthropic), the families add up as 3 Fable + 3 Mythos + 6 Opus + 4 Sonnet + 1 Haiku. The lone Haiku is Claude Haiku 5.5. A fourth Mythos row probably means that someone entered Claude Mythos Preview, which these platforms don't list.

*Check 2: the short column totals seven and nests inside the long one.* Any model marked for Microsoft Foundry (hosted on Azure) must also be marked for Anthropic-hosted Foundry and for the two Google Cloud offerings. A model ticked for Azure hosting alone is a data-entry mistake.

*Check 3: the gap is ten.* Subtracting seven from 17 leaves the models listed for Anthropic-hosted Foundry and missing from Azure-hosted Foundry:

| Family | Versions in the gap |
| --- | --- |
| Fable | Claude Fable 5.2, Claude Fable 5.1, Claude Fable 5 |
| Mythos | Claude Mythos 5.2, Claude Mythos 5.1, Claude Mythos 5 |
| Opus | Claude Opus 5.6, Claude Opus 4.7, Claude Opus 4.6 |
| Sonnet | Claude Sonnet 4.6 |

The gap takes in every Fable and Mythos version on the long list, so the Azure-hosted column should show only Opus, Sonnet and Haiku rows.